A secondhand vinyl store has 30,000 record descriptions to rewrite and no deadline tighter than next month. Its Python script sends them one at a time. Separately, the store's shopper chat repeats a long grading guide in every request, and the developer's attempt to cache it doesn't seem to take effect.

The rewrite fits batch processing on the Messages API, which runs offline at 50 percent cost. Nobody is waiting on those results, so offline handling is acceptable.

The chat problem concerns prompt caching. The `claude-api` skill, an Agent Skill bundled with Claude Code, covers three parts of it: designing a stable prefix, placing breakpoints, and auditing for silent invalidators, the things that break a cache unnoticed. That audit is where this developer should start.

The skill includes batch guidance too. Because the script imports `anthropic`, it activates automatically, and `/claude-api` invokes it by hand.